**A failure with no value to fix**

A remediation list built from Claude Compliance API Security posture results may contain an entry that failed but has no current value at all. Such an entry is a manual control: among failed entries, `"current_value": null` is the marker, because no field states a control's kind. Failed entries that do have a value need care too, since a mismatch with the recommendation is not the only possible cause. An attestation that the response withholds, leaving `attestation` as `null`, can lead to the same `status`, `failed`.